To retrieve a listing of groups through the Claude API's compliance routes, a client sends a `GET` request to `https://api.anthropic.com/v1/compliance/groups`. What comes back is a JSON body whose `data` array holds the groups, together with pagination fields that show whether more remain. This operation, `GET /v1/compliance/groups`, is named List Compliance Groups.